`/eval-builder`, the public beta Claude Code command that builds evals for `/code-review` from past pull requests, works only while telemetry is left on. Setting `DISABLE_TELEMETRY` turns the command off, and so does setting `CLAUDE_CODE_DISABLE_NONESSENTIAL_TRAFFIC`. Those two aren't the whole list, because a few other settings have the same effect on `/eval-builder`.